Making a Claude API application feel faster to the person in front of it is a different goal from cutting the total time a task takes. One change serves mainly the first goal, by letting output appear as it arrives. It is worth offering when someone is actually watching the response and the code does not already work this way. That change is streaming, and its gain lies more in perceived wait than in overall duration.